No summary often came back for long conversations when Anthropic tested Claude Opus 5.6 with the token limit at 4,096. In those tests its summaries also ran longer than the ones Claude Opus 5.5 wrote. Developers using the compaction beta should therefore allow 16,000 tokens or more, or 64,000 or more together with streaming if effort is set to `xhigh` or `max`. The parameter to raise is `max_tokens`, which the Java and PHP SDKs call `maxTokens` and the C# and Go SDKs call `MaxTokens`.